`build-report-lite.mjs` serves as the fallback report builder for Claude API skill evals and is extracted with the skill every time. It writes a single static `report.html` with three parts: a per-variant summary, a sortable per-case table, and a link to each trace file. The table shows the primary metric per variant, the split, tags and prompt. Transcripts are not inlined and there are no charts.